To trim spending, the maker of a podcast-production agent flips the same long conversation to a cheaper Claude model whenever a step looks easy, such as tidying episode titles. Each flip to a model with no matching cache entry means processing the history from scratch.

Prompt caches on the Claude API are model-scoped: an entry written by one model is unavailable to another. A model switch invalidates the tools, system and messages caches. Tool, system prompt and effort changes have cache-preserving forms on supported models, but a model switch has none.

Restructure the agent so the main loop stays on a single model for the whole session. When an easy step comes up, spawn a subagent, a separate helper running on the cheaper model, for that sub-task. The main conversation keeps its model, so its cached prefix remains usable.